**Q: mgdb only does sequence matching, right? No structure search?**

No, it does both. The mgdb plugin, which gives Claude read-only access to a database of proteins from genomes and metagenomes in public archives, can search for distant relatives of a protein either by sequence or by structure. That is in addition to looking a protein up by its sequence or matching it to close known relatives. Its tool list includes `seq_search` as well as tools such as `foldseek_search` and `afdb_structure`. If you are after remote relatives, you can therefore take either route, sequence or structure.